**Token use on a capable model and a memory that wasn't kept**

An IT manager reviewing usage finds tokens charged to one of the organization's most capable models that she can't tie to anyone's chats. The same week, a colleague reports that Claude didn't save something to memory.

Both can come from one addition. Claude Desktop v20.12914.0 (2026-12-31) added an automatic safety check of what Claude saves to memory in the Claude tab, for third-party (3P) deployments. Content that fails the check isn't saved. Each save is checked up to twice, and the checks use tokens of one of the organization's most capable models.

She should also look at the setting `skillScanningEnabled`. Where it is `true`, a memory that couldn't be checked isn't saved either, so a missing memory doesn't always mean that the content failed the check.